**Checking whether a failed version upload landed**

I'm hardening a release script for the Claude Platform Plugins API. If Create a version dies with no response, how should the script work out whether the version was stored, and is there anything to save beforehand?

**Answer:** Save the plugin's `latest_version_id` before each upload. After a failure, list the plugin's versions and examine those that are newer than the recorded one. If no ID was recorded, examine the versions created since your first attempt.

Among those candidates, look for one whose `created_by` is an `api_actor` with your key's `api_key_id`, comparing `release_notes` too if the key is shared or its ID is unknown. These checks are reads, so the key needs a read scope along with `write:plugins`.